**For monitoring, which Claude API status code signals that our retention settings block a model? I assumed it's one code for all of them.**

There are two. Covered Models require 30-day data retention unless your organization qualifies for zero data retention with them. When your configuration doesn't meet that requirement, requests to Claude Opus 5.6 or to Claude Fable 5.2, 5.1, or 5 return a 400:

```json
{
  "type": "error",
  "error": {
    "type": "invalid_request_error",
    "message": "In order to access this model, your organization or workspace must have data retention enabled."
  }
}
```

Claude Mythos 5.2, 5.1, and 5 return a 404 `not_found_error` instead. That 404 is ambiguous, because it can also mean you lack access to the model. Ask your account team to confirm access before you turn on retention.